Keeping a deck on brand matters whether a slide is being created or revised. To avoid adding off-brand elements, Anthropic's PowerPoint add-in looks at the deck's slide master, layouts, fonts, and color scheme, and draws on them in both kinds of work. Compliance with the template is what it aims for, so users should still review changes before finalizing. In Claude for PowerPoint (Pro, Max, Team, and Enterprise plans), this behavior is called template awareness.